A test case that both passes and fails counts as genuinely flaky under the definition used by Quality Supervisor, a Claude marketplace plugin for Qase. A test that is simply broken is treated as a different kind of problem. The job of finding the flaky cases in a Qase project and keeping them apart from the broken ones falls to the plugin's `analyzing-test-flakiness` component.